A customer support lead often receives incident write-ups in which the main point is buried and the follow-up tasks belong to nobody. He wonders how an agent could be told to avoid both faults. The `postmortem-report` skill in Anthropic's "Ship Your First Managed Agent" workshop sample, which instructs an agent on writing a postmortem PDF, covers both in its list of required contents.

First on that list is a headline and a summary of three or four sentences. The short opening fits the skill's stated aim that a director understands the event in one minute. Last on the list are action items, and each one must have an owner team and a priority. A postmortem that follows the skill would let the support lead read the short summary and then see which team holds each task and how urgent it is.